# Worked example: from API call to Terraform download

An administrator at Acme is scripting customer-owned storage for Enterprise Frontier Safeguards, a beta feature set. The aim is to hold a workspace's Sealed Safety Data in a Google Cloud Storage bucket named `acme-claude-retention`. She starts with the Admin API through the Python SDK:

```python
client = anthropic.Anthropic()

storage = client.beta.organization.external_storage.create(
    display_name="Claude retention",
    provider_config={
        "type": "gcp",
        "project_number": "123456789012",
        "bucket_name": "acme-claude-retention",
        "region": "us-east5",
    },
)

print(f"id: {storage.id}")
print(f"status: {storage.status.type}")
```

The script prints `id: estrg_01SDCCSbTxrXDpWc1phhtcfK` and `status: pending_configuration`. The full response has `type` set to `external_storage`, echoes `display_name` and `provider_config`, carries `created_at` and `updated_at`, and shows null for `user_profile_id` and `setup_template_version`.

Looking in her Google Cloud project, she finds no bucket. That's expected. The call produced only an External Storage, which is Anthropic's record of the bucket and appears in the Claude Console as a storage destination. With that record in place, the Console can fill in her Terraform commands.

The next morning she has lost the `id` and reruns the script. It fails with `storage_already_registered`, since her organization already has a record for this bucket. She sends `GET /v1/organizations/external_storage`, finds the record, and takes its `id`.

To get the file that creates the bucket, she goes to the Console's Data retention page, in the same Anthropic organization that made the registration. She selects **Organization**, clicks **Finish setup** beside the bucket, picks **Terraform**, and enters the project's ID. She downloads `customer-bucket-setup-gcs.tf` to an empty folder.